A school district's technology office wants to upload next term's lesson-planning plugin in July but keep teachers on the current build until classes start.

In the Claude Enterprise Plugins API, the plugin's pin determines what happens after `POST /v1/organizations/plugins/{plugin_id}/versions`. A pinned plugin is fixed to a chosen version, shown by `served_version_pinned`.

- If the plugin is not pinned, the new version is normally served as soon as it is stored. When content scanning is on, members can lose the plugin.
- If the plugin is pinned, the new version is stored but not served until someone chooses it.

The office should therefore pin first, by sending the currently served version as `served_version_id` to `POST /v1/organizations/plugins/{plugin_id}`. It can then upload in July and choose the new version in September. A pinned plugin cannot be unpinned through the API or in claude.ai.